**When Claude Code tells you to contact your admin about cloud sessions**

Suppose Claude Code answers a cloud request with `Cloud sessions are disabled by your organization's policy. Contact your organization admin to enable them.` Cloud sessions and the commands built on them are then unavailable to you, and a local session is the place to continue. This wording differs from the messages shown when the policy couldn't be loaded at all. Here the cause is an organization setting: the `allow_remote_sessions` policy is off.